Flexibility is described as essential to problem choice in Anthropic's bio-research plugin, because the researcher is understood to be selecting a whole family of possible projects and not committing to one route. The Intuition Pumps skill, found in the file `01-intuition-pumps.md` of the scientific-problem-selection skill, gives this idea the name Think in Ensembles.